While cleaning up an autocomplete service for a code editor, a developer finds an old header, `fast-mode-2026-02-01`, attached to every call. It was added to unlock quicker responses. The service is now moving to Claude Fable 5.2 on the Claude API, and nobody knows whether deleting the header breaks things or whether leaving it does.

Neither is a problem on the Claude API. The feature involved is fast mode, which a Messages API request asks for with `speed: "fast"`. With Claude Fable 5.2, fast mode has no need for the `fast-mode-2026-02-01` beta header, so it can be removed. Claude API requests that continue to include it go on working.

The developer can switch the model to `claude-fable-5-2`, keep `speed: "fast"`, and take the header out in the same release or in a later cleanup.